# Four mistaken beliefs about `budget_tokens`

Extended thinking is Claude's legacy way of requesting reasoning before an answer: a request sends `thinking.type: "enabled"` along with a `budget_tokens` number. Developers often assume that it reaches further than it does.

**"I can give my agent a budget in Claude Managed Agents."** No such setting exists for the developer. When an agent runs on a Claude 4.5 model, Managed Agents enables manual thinking on its own, with a fixed budget that cannot be changed. When the agent runs on a newer model, adaptive thinking is used. The control that Managed Agents offers in its place is effort, which is set on the agent's model.

**"Claude Mythos Preview takes a budget wherever Claude is offered."** Only the Claude API lists Claude Mythos Preview for extended thinking, and the status there is available. The AWS, Google Cloud and Microsoft Foundry offerings do not list it for the feature.

**"Moving to another cloud avoids the deprecation on the 4.6 models."** Claude Opus 4.6 and Claude Sonnet 4.6 carry deprecated status for extended thinking on each platform that lists them: the Claude API, Amazon Bedrock (bedrock-runtime), Claude Platform on AWS, Claude Models on Google Cloud (Anthropic managed and Google managed) and Microsoft Foundry hosted on Anthropic. Adaptive thinking is the recommended alternative to extended thinking.

**"Bedrock has one model list."** It has two. Amazon Bedrock supports extended thinking on Claude Haiku 4.5 only. Amazon Bedrock (bedrock-runtime) supports it on Claude Opus 4.5 and Claude Haiku 4.5 as available, and on Claude Opus 4.6 and Claude Sonnet 4.6 as deprecated.

On Claude 4.7 and later models, a request with a budget fails with a 400 error.